**Q: Auto-generating one Claude API tool per endpoint gave me a long list of near-duplicates for pull requests. Is there a better layout?**

Group related operations into fewer tools. Instead of separate `create_pr`, `review_pr` and `merge_pr` definitions, offer one tool with an `action` parameter:

```json
{
  "name": "manage_pr",
  "description": "Creates, reviews or merges a pull request. Use it for any of those three operations. The action parameter selects which one runs. It does not list pull requests.",
  "input_schema": {
    "type": "object",
    "properties": {
      "action": {
        "type": "string",
        "enum": ["create", "review", "merge"],
        "description": "The pull request operation to perform"
      }
    },
    "required": ["action"]
  }
}
```

Fewer, more capable tools reduce ambiguity at selection time and make the tool surface easier for Claude to navigate. A real version would add whatever other parameters each action needs.